**Scenario: a second Okta service app needs the Claude API**

One Okta service app already calls the Claude API through Workload Identity Federation, exchanging Okta-signed tokens for short-lived Anthropic access tokens. A second workload now gets its own app on the same custom authorization server. Knowing where each setting lives shows what to revisit.

**New with the app.** A fresh **API Services** integration (OIDC, machine-to-machine) has its own Client ID and its own client authentication method.

**Kept on the server.** Audience, scope, access policy and custom claims are settings of the custom authorization server. The policy deserves a look: it needs at least one rule allowing the new app to request a scope that exists on the server, such as `anthropic.access`. Okta rejects a `client_credentials` request that lacks a granted scope.

**What the new tokens contain.** The `iss` claim is the server's issuer URL. The `aud` claim comes from the server's audience and must be `https://api.anthropic.com`, the fixed value that Anthropic validates. The `sub` claim is the new app's Client ID.

**Matching at Anthropic.** A federation rule decides which tokens map to a service account. The first app's rule identifies it by `sub`:

```json
"match": {
  "subject_prefix": "0oa1b2c3d4e5f6g7h8i9",
  "audience": "https://api.anthropic.com"
}
```

A rule for the second app can take the same shape with the new Client ID in `subject_prefix`. To match on something other than the Client ID, add a claim to the access token in the authorization server's **Claims** tab, then match it with the rule's `claims` map or a Common Expression Language (CEL) `condition`.